**I spotted the same event ID in two different `requires_action` idle events. Is Claude Managed Agents asking me to retry the tool?**

A repeat listing is not a retry request. In a Claude Managed Agents (beta) session with async tools, where the agent continues working while tool calls run, several idle events can list one call. This is one possible order while a call `E1` is open:

```text
agent.custom_tool_use      E1, deploy
session.status_idle        requires_action, event_ids: [E1]
session.status_running
user.message               "While that runs, draft the release note."
agent.message              the draft
session.status_idle        requires_action, event_ids: [E1]
```

A client that executes each idle event's list would deploy twice. Start the tool from the call's own `agent.custom_tool_use` event, if the call is allowed, and run each call only once.